Robin (Workplace), the Claude marketplace integration for the Robin workplace platform, covers two areas. The first is desk booking. The second is workplace planning, which consists of stack planning (how a building's desks divide across floors and departments) and scenario planning (draft seat assignments on a floor plan). The planning features are for workplace teams that have Robin's planning permissions.